**Blaming the cyclist for a server fault**

A bike shop's website turns a customer's description of a noise or a wobble into a repair estimate using the Claude API. Whenever a call fails, the page says "Please rephrase your description." Logs show that some of those failures are HTTP 500, and customers who rewrite their text three times are fixing nothing.

Status 500 carries the error type `api_error` and locates the fault on Anthropic's side. It has two causes: a temporary service issue, or a bug in API processing. A badly formed request is reported differently, as a 400 `invalid_request_error`, which is not retryable.

A 500 is retryable. The site should keep the customer's text and resend the call with exponential backoff, lengthening the pause after each failure. The Anthropic SDKs do this for 5xx errors automatically, twice by default. If the errors persist, status.anthropic.com is where to look.